**Client settings to change before going live**

*My hand-written Python loop for async tools works in testing. Any client default that could bite in production?*

Look at retries. The SDK's default is 2, which is low for a Messages API loop that keeps slow jobs running after it answers calls with `status: "running"`. A short API overload can use up those retries and end the loop within seconds. The loop's `finally` block then stops the work that's still running, so a build or test run that was minutes in is cut off. Raise the number on the client, for example with `max_retries=10`. The advice to raise the client's retries applies in the other SDK languages too.